**From 169,938 tokens to 4,901 in two turns**

A drop from 169,938 context tokens at turn 4 to 4,901 at turn 6 was recorded for the research agent in the Claude Cookbook's context engineering guide of March 20, 2026. Two Claude API context edits, enabled through beta flags, caused it, both at turn 5. About 81,993 tokens went away when 2 old tool results were cleared by `clear_tool_uses_20250919`. The earlier turns were next swapped for a summary of roughly 2,839 tokens by `compact_20260112`. The memory tool was also active, and the trigger values were demo tuning.